Twenty minutes before a demo, a podcast show-notes generator stops getting access to the Claude API. It signs in with a token from its identity provider, and the developer's instinct is to print that token and pick through it field by field.

A faster first step exists for Workload Identity Federation (WIF), the exchange of an identity provider's JWT for a short-lived Anthropic token. The developer should open the authentication history page in the Claude Console: https://platform.claude.com/keys/workload-identity?tab=history. For recent exchange attempts, it shows three things: the issuer and federation rule that Anthropic evaluated, the JWT claims that it inspected, and the validation step that failed. With that information, checking the JWT by hand is usually unnecessary.

One group of failures is absent from the page. Requests rejected with `400 invalid_request_error` leave no history entry, and their response messages name the problem directly.